After learning that `WebFetch(domain:example.com)` matches a domain, a technical writer named Osei tries to work out what to put in parentheses for web searches in Claude Code. He just wants Claude to stop searching the web in this project.

Nothing goes in parentheses. The `WebSearch` tool takes no specifier (the part of a `ToolName(specifier)` permission rule that narrows the match), so it is allowed or denied as a whole. Osei adds the bare name to `permissions.deny` in settings:

```text
WebSearch
```

The bare-name form also works for matching all uses of another tool. Two examples are `ExitPlanMode`, which presents a plan for approval and exits plan mode, and `ShareOnboardingGuide`, which uploads `ONBOARDING.md` and returns a share link, available to claude.ai subscribers on Team and Enterprise plans. To match every use of either one, he writes its name without parentheses.